An appliance maker wants every product manual checked for outdated part numbers. The manuals have nothing to do with one another, and together they hold more text than one context window. A single agent reading them in sequence runs out of room.

The orchestrator strategy suits this job. The frontier model runs the loop: it plans, dispatches pieces to other models and synthesizes what comes back, while the bulk work is delegated. It fits work that fans out across genuinely independent files, documents or cases, especially beyond one context window. Frontier cost scales with how hard the pieces are to coordinate.

To build it, the developer uses multiagent orchestration in Claude Managed Agents, configuring an orchestrator agent and the subagents it can call, each with its own model. The result should still be compared with a single model tuned across effort levels.